**The scan held back our release. How do I look inside it?**

*I run our Claude Enterprise org. Content scanning is keeping a plugin version from members, and I figure that locks its files for me as well.*

The files remain available to you. The Plugins API returns a version's archive whatever its content-scan result, so admins can inspect versions withheld from members. Use an Enterprise Admin API key with the `read:plugins` scope and call:

```
GET /v1/organizations/plugins/{plugin_id}/versions/{version}/content
```

The response is the stored `.zip`, with `Content-Type: application/zip`. Put a real version ID (it has the `pluginver_` prefix) in `{version}`, because this endpoint does not accept `latest`. The API is limited to Claude Enterprise organizations; Claude Console organizations and those with HIPAA readiness enabled can't use it.